A data engineer already uses the AWS CLI, so his team configured Claude Desktop to authenticate to Claude Platform on AWS with a named profile on each device. On his Windows machine, he tries to open a Code session in his Linux distribution and the app refuses.

The credential method is the cause. When Claude Desktop uses an AWS profile (**Credential kind** set to **Cloud vendor profile**), it refuses Code sessions in Windows Subsystem for Linux (WSL). For those sessions, use an API key or a helper script instead. The API key is generated in the AWS Console under **Claude Platform on AWS > API keys**, and keys from the Claude Console don't work. A helper script lives on each device and prints the key, which suits cases where the key can't be stored in the configuration.